A nonprofit's technical lead finds that extra usage has been switched off for her whole Anthropic organization during a budget freeze. She manages an organization-wide spending cap in Terraform and worries that its figure is lost and must be entered again later.

The figure is kept. The `anthropic_beta_spend_limit` resource in the Anthropic Terraform provider (public beta) has a read-only Boolean, `is_enabled`, that reports this state. For an `organization` limit, it is `false` when extra usage is switched off for the organization. In that case `amount`, the size of the cap, is kept and applies again when extra usage is switched back on.

Because `is_enabled` is read-only, she can't flip it in her configuration; it only reflects the extra usage setting. For other limits, meaning `user` and `workspace` limits, the value is always `true`.